# Worked example: a refactoring session on Claude Code 2.1.260

Priya upgraded to Claude Code 2.1.260, released on September 3, 2026, and started a refactor in fullscreen mode with Claude Fable 5.1. Her project had strict sandbox mode on, through `sandbox.allowUnsandboxedCommands: false`.

She wanted to watch the edits as they happened, so she typed:

```text
/diff
```

That release had added a diff panel that opens beside the conversation in fullscreen mode. It showed her uncommitted changes as Claude edited, and running `/diff` again would toggle it closed.

Halfway through, the work reached a harder module, and she opened `/effort` to change the effort level. Version 2.1.260 had improved this command on Claude Fable 5.1 so that a mid-session effort change no longer invalidated the prompt cache. Her switch therefore left the cache valid.

Next she ran the build herself from the `!` bash-mode prompt, where a user types shell commands directly:

```text
! npm run build
```

The command ran outside the sandbox despite strict sandbox mode. This was intended. The release had changed commands typed at the `!` prompt to behave like commands typed into her own terminal, so she gave them the same care.

With the build passing, she requested a cloud review:

```text
/ultrareview
```

The review was still running after half an hour. Before 2.1.260 the wait ended at 30 minutes, but the release had extended it to up to 45 minutes for both `/ultrareview` and `claude ultrareview`. Claude Code kept waiting, and the review finished inside the longer window.